Hana runs IT for a university research lab with Macs and Linux machines on mixed app versions. She plans to block Claude Console sign-ins from outside organizations on Monday and wants no lockouts.

The switch is `enforceConsoleSignInOrgList` in Claude Desktop on 3P (since version 5.11492.0, MDM profile only). It applies where the profile sets `forceLoginOrgUUID` and uses Claude Console sign-in with the Anthropic (Claude API) provider. Her preparation:

1. Add the lab's Claude Console organization ID to the Required organization list. The Claude organization's ID does not cover it.
2. Update all devices first. An earlier version ignores the key, and on Linux can reject the whole file.
3. Warn people whose key was saved by an earlier version that they must sign in again.
4. Check the values. An unreadable value counts as on, and a `[]` or unreadable list then allows no organization.